`modelPricing`, the managed setting that carries rates to Claude Code clients, is filled in by a Claude apps gateway (v2.1.268 or later) unless a policy's `cli` block already sets it. The gateway adds the `pricing.multiplier` from `gateway.yaml` and, for every model ID a client can request, the override row of the first upstream that serves that ID. A rate that only a failover upstream charges stays on the gateway. No row is added when that first upstream has a `groups` list.